Server-Sent Events, abbreviated SSE, is the wire format that a Claude API stream returns to developers who use raw HTTP instead of an SDK. Each event has an `event:` line naming its type and a `data:` line carrying its JSON payload, and a blank line separates it from the next event:

```
event: content_block_stop
data: {"type":"content_block_stop","index":0}

event: message_delta
data: {"type":"message_delta","delta":{"stop_reason":"end_turn"},"usage":{"output_tokens":12}}
```